**`claude_artifact_folder_moved`**

`claude_artifact_folder_moved` is an activity type in the Claude Compliance API activity feed (`GET /v1/compliance/activities`). It records that a folder for artifacts was moved into, out of or between other folders. The move is recorded whether the folder's owner or someone else made it, and whether or not a folder is shared. `claude_artifact_folder_id` holds the "cfld_..." tagged ID of the moved folder. Artifacts and folders inside it moved along with it and are not recorded as moves of their own.